**A user typed a new question while the turn was paused. Can I tack it onto the next request?**

*Chat app on the Claude API. The last response had `stop_reason` `pause_turn`, and a `web_search` call had no result yet.*

Leave it out of that request. A server tool is still waiting when its `server_tool_use` or `mcp_tool_use` block has no result block. In that state, after `pause_turn`, the final entry of your next request has to be the paused response itself, sent as an `assistant` message.

Any user message placed after it keeps the waiting tool from running, and the API returns `was found without a corresponding ... block`. If you already hit the error, delete the added user message and resend.